# Three Strategies, Three Lecture Examples: A Comparison

The Problem Inversion Strategies reference in the Bio-Research plugin's scientific-problem-selection skill, published in Anthropic's knowledge-work-plugins repository, offers three ways to turn a problem on its head. A researcher can unfix parameters, achieve a comparable goal B when goal A cannot be achieved, or say "I have the answer; what is the question?" Each strategy comes with an example from lectures.

| Strategy | Example | Starting problem | What was inverted |
|---|---|---|---|
| Unfix Parameters | Spatial transcriptomics | Technique, cell types and context all fixed | The fixed parameters |
| Comparable Goal Substitution | PROTAC story | Failed to degrade a specific therapeutic target | The goal |
| Answer Seeking Question | Steroid receptor | No single receptor existed for the steroid | The question |

In the first example, a study of APC-T cell interactions in the tumor microenvironment is stuck. Unfixing yields three questions: what else could measure these interactions (technique), what other interactions matter in tumors (cell types), and where else APC-T interactions matter (context).

The PROTAC story swaps goals. Mapping which kinases are degradable replaced the failed goal, and the reference rates it more impactful as a general principle plus method validation. It also cites the discovery that target engagement is not the same as degradation.

For the steroid, a search for the one receptor found binding to multiple receptors at different affinities. The replacement question was how a finite pool of receptors senses infinite lipids, and the answer was combinatorial sensing, with each pattern a unique "chord". The reference calls that result more interesting than the finding originally intended.